Scrubbing an old snapshot from a Claude Managed Agents memory store over plain HTTP requires its version ID. The store's history supplies it through `GET /v1/memory_stores/{memory_store_id}/memory_versions`, and the redaction itself is `POST /v1/memory_stores/{memory_store_id}/memory_versions/{version_id}/redact`. A single memory, as opposed to one of its snapshots, is addressed with `POST /v1/memory_stores/{memory_store_id}/memories/{memory_id}`. Because memory stores are a public beta, requests carry the `agent-memory-2026-07-22` header, without `managed-agents-2026-04-01`; the pair together returns a 400.